A developer building a meeting-notes product asks the Claude API for the newest roster of companies that can qualify for zero data retention (ZDR) and gets "not found" back.

Her call is `client.beta.user_profiles.eligibility_lists.list` in the Python SDK, which finds versions of Anthropic's ZDR eligibility list under the `platform-efs-attestation-2026-11-05` beta. A 404 error there calls for two checks. She confirms that her company accepted the Platform Zero Data Retention terms, and that her credential belongs to the organization serving her end customers, the businesses that use her product. Access can take a few minutes. If the 404 continues, or the request succeeds with an empty `data` list, she asks her Anthropic account team.

One case is not a fault. When a company's end customers apply to Anthropic directly, the company doesn't get the list, so the 404 is expected.